**Which identifier links a late result to its call: the tool call's `id` or the short reference?**

Your code uses the call's `id`, which goes in `tool_use_id`. With async tools on the Claude Messages API, you answer a slow call with a `status: "running"` result and later send another `tool_result` block for the same call. The API adds short text of its own to running results and late results, and that text gives each async call a short reference. Only Claude uses the reference. It isn't the call's `id`, and your application neither sends it nor parses it. You might still spot it in Claude's responses or thinking, but it doesn't prove that a result is real, and your code has nothing to do with it.